The top-level `CacheControl` field on `MessageNewParams` asks for automatic placement of the prompt cache marker: it lands on the last cacheable block of the Claude API request.

```go
params := anthropic.MessageNewParams{
    Model:        "claude-opus-5-6",
    MaxTokens:    16000,
    CacheControl: anthropic.NewCacheControlEphemeralParam(),
    Messages:     messages,
}
```

The Claude Go SDK also accepts `CacheControl` on an individual block. That alternative leaves the position to the developer, with the last `System` block being one such choice.